**Q: skill-creator: how does the results viewer server get shut down?**

With a `kill` command. The skill-creator skill in Anthropic's claude-plugins-official repository tells Claude to stop the eval viewer server, which shows test results in your browser, once it is done with it:

```bash
kill $VIEWER_PID 2>/dev/null
```

The `VIEWER_PID` variable is set earlier. The skill has Claude launch `eval-viewer/generate_review.py` in the background with `nohup` and then record the process ID with `VIEWER_PID=$!`. The shutdown instruction appears in the skill's step for reading the user's `feedback.json` after the review.